**`next_page` in a Claude Academy enrollments response**

`next_page` is the value that a response from the Admin API's enrollments endpoint supplies for fetching the following page. Pass it back as the `page` parameter, and repeat the filters and order that the earlier request used. A `null` value marks the last page.

```
GET /v1/organizations/academy/enrollments?order_by=updated_at&order=asc
GET /v1/organizations/academy/enrollments?order_by=updated_at&order=asc&page=<next_page>
```

Here `<next_page>` stands for the value returned by the first request.